**Q: Minimum signature hash for certs on a Claude Enterprise MCP tunnel?**

SHA-256. Anything stronger is fine as well, and anything weaker doesn't meet the requirements. The rule covers both kinds of certificate that you might bring to an MCP tunnel in Claude Enterprise: the certificate authority (CA) certificate, which is a private, self-signed root, and the server certificate when you issue it yourself. Signature strength is separate from the key requirements (RSA size or ECDSA curve), so check each one independently on both certificates.